Amara is an observability engineer whose company runs a third-party (3P) deployment of Claude Desktop with an OpenTelemetry collector already configured. She follows the company's other services through traces, the step-by-step records of how an operation ran, and she would like the same kind of data for the agent work people do in the app.

The setting she needs is `otlpTracesEnabled`, which Claude Desktop v1.22209.0 (2026-07-16) added for 3P deployments as a beta. When it is enabled, Claude Desktop also exports OpenTelemetry traces to the configured collector. The traces come from two places: Cowork tasks and Code sessions. Because they go to the collector that the deployment already names, Amara finds them there after she turns the key on. She notes the beta status in her rollout plan.